`ANTHROPIC_DEFAULT_SONNET_MODEL` is the variable that Microsoft Foundry users of Claude Code can set to a model they have deployed. It matters because Claude Code 2.1.332 (November 25, 2026) changed the default model on Microsoft Foundry to Sonnet 5.5. Foundry users were given two options: deploy `claude-sonnet-5-5`, or set this variable to an existing deployment.

```
ANTHROPIC_DEFAULT_SONNET_MODEL=<a model you have deployed>
```